**Both configurations missed the optimizer's forecast range this round. Does that mean the forecasting step in my Claude cost search failed?**

A miss is something the step is built to use. Requiring the optimizer to state intervals for score and cost before measuring turns every round into a correction of its own predictions.

One measured search went much like yours. Both round-2 cells, the configurations tested that round, landed just below the optimizer's predicted intervals. The optimizer said so and re-centered its estimates. For round 3 it registered a falsifier, an outcome named in advance that would mean the lever under test was dead, and that falsifier caught cleanly that the prompt lever produced no win.

Have your optimizer acknowledge the miss, then shift and widen the next round's intervals.